# Glossary of web search terms in the Claude Messages API

**Caller.** The place a search is launched from, controlled by `allowed_callers`, which every version of the web search tool accepts. With `["direct"]`, Claude invokes the search itself. With `["code_execution_20260120"]`, Claude invokes it from code execution. The second value is the default on `web_search_20260209` and later. Models without programmatic tool calling need `["direct"]`, or the API returns a 400 error.

**Dynamic filtering.** Claude writes and runs code that trims search results before they reach the context window. It is available with Claude 4.6 and later models and Claude Mythos Preview.

**Response inclusion.** The `response_inclusion` parameter, which requires `web_search_20260318` or later. It defaults to `"full"`. Setting `"excluded"` leaves out nested `server_tool_use` and search result pairs once a completed code execution call in that same response has consumed them. The response gets smaller while token usage stays put, since what Claude reads is the code's output.

**Search cap.** The `max_uses` parameter, a limit on searches per turn. For sizing, one-fact lookups tend to need 1–3 searches, and comparisons or research across several entities can run to 10 or more.

**Turn.** The unit that `max_uses` is measured over, which may cover more than one request. A request extends the current turn if it resumes after `pause_turn` or if its final message holds nothing except `tool_result` blocks. Earlier searches in the turn stay on the tally, apart from those Claude ran from code execution through dynamic filtering.

**Resumption token.** Part of Resumable Messages, which is in beta. A turn resumed this way has `max_uses` applied to each request separately, so its total number of searches can go past the configured value.